**Someone told me OpenTelemetry in the Anthropic SDK is first-party API only. True?**

*We reach Claude through Microsoft Foundry today and have a second workload on Amazon Bedrock. Everything is plain Messages API calls.*

That's wrong for your case. OpenTelemetry tracing in the Anthropic SDK is available for the Messages API, on all models, on Microsoft Foundry, Amazon Bedrock, Amazon Bedrock (bedrock-runtime), and Claude Models on Google Cloud (Google managed). The SDK emits a span for each request in your application, and your exporter forwards it. One limit matters if your plans grow: on these four platforms, the Messages API is the only API listed as supported. SDK tracing for Managed Agents is listed on the Claude API, Claude Platform on AWS, and Claude Models on Google Cloud (Anthropic managed).